**Q: My understanding is that once I attach a customer-managed key to an Anthropic Workspace, I'm stuck with that `external_key_id` and have to rotate on the cloud side. Is that so?**

That's correct. A Workspace's `external_key_id`, the ID of its customer-managed encryption key (CMEK) configuration, is write-once. After a key is attached to the Workspace, it cannot be detached and it cannot be replaced with another. Key material can still be rotated: you rotate the underlying key on your cloud KMS, and the `external_key_id` stays the same. The field appears as a read-only attribute on the `anthropic_beta_workspace` data source in the Anthropic Terraform provider, where it will show the same value before and after a rotation.